**What Claude does inside four Powered by Claude products**

Powered by Claude is a page on claude.com, at claude.com/partners/powered-by-claude, that presents a curated list of businesses using Claude "to build better, faster, and safer." Each listing carries category tags such as Coding tools, Creative content, Cybersecurity, Business intelligence, Data and analytics, and Communications. Some listings state exactly where Claude fits, and four of them show how varied that role is.

In software engineering, Blitzy calls itself the first autonomous software development platform built for large, complex enterprise codebases. It ingests millions of lines of code, maps every dependency, and then orchestrates thousands of specialized agents to plan, build and validate production-ready code. Blitzy's listing says Claude powers the core of this process, from relationally mapping whole codebases to writing, refining and testing code before it goes back to engineers.

In security, Elastic Attack Discovery uses Claude to analyze the alerts in a customer's environment and identify threats. Elastic calls itself the "Search AI company," with one platform for search, observability and security built on Elasticsearch, and its listing says more than half of the Fortune 500 rely on its solutions.

In law, GC AI is a platform built on Claude for in-house legal teams. GC AI says Claude powers its contract analysis, redlining and legal research workflows, with domain-specific prompting, system-level context and enterprise-grade guardrails.

Finout, a FinOps company, works with Claude differently: its integration tracks spending on Claude. It automatically ingests cost and usage data via Claude's Admin API and shows teams that data across models, tokens, service tiers and workspaces, next to other cloud and SaaS spend in one unified view.